**Diagnosing `must leave the wait tool available after its last message`**

`must leave the wait tool available after its last message` means a mid-conversation tool change took the async wait tool away while `messages` still held a running or late result. Look through the Claude Messages API history for two blocks. A `tool_removal` block withdraws the wait tool and is answered by adding it back. A `tool_addition` block that defines a custom tool named `wait` replaces it and is answered by renaming that tool, or by removing the block if Claude never called it. When both are present, undo both.